A supervising employment lawyer receives a dismissal memo drafted with no legal database connected, and he has time to verify only a few points before a meeting. The termination-review skill, part of the employment-legal plugin in Anthropic's claude-for-legal repository, names where to begin when citations come from training knowledge. Its example reviewer note lists the highest-fabrication topics in termination-law memos. They are final-pay timing; the group/individual distinctions under OWBPA, the federal law on releases for employees 40 or over; state-specific NDA and non-disparagement rules, with CA SB 331 as the example; and positions of the NLRB (National Labor Relations Board), with McLaren Macomb as the example. The note says to "spot-check those first". The lawyer can find the affected citations by their inline `[model knowledge — verify]` tags.